**How do I clear grant_required?**

*Getting `grant_required` on External Storage requests. What's the fix? And will it work the moment we're approved?*

`grant_required` means Anthropic's approval for customer-owned storage with Enterprise Frontier Safeguards (EFS, in beta) doesn't cover your workspace, or your organization when you're registering or activating. Start by confirming that an Organization Admin has accepted the EFS and Enterprise Data Controls terms. After that, ask your Anthropic account team for approval and resend the request.

It may not work instantly. A fresh approval can need a short while to reach the API, so an immediate request may still get `grant_required`. Try it again, and go back to your account team if the error persists.